Halfway through registering a tool, game developer Sasha pauses over which string to type. His function is called `send_slack_message`, and his first guess for the registered name is `mcp_notifications_send_slack_message`.

That guess has too few underscores. In Anthropic's agent-sdk-workshop (Agent SDK, Python), names in the `TOOL_CATALOG` dict of `02-breakouts/_shared/tool_library.py` follow the convention `mcp__<category>__<tool_name>`. Double underscores separate the three parts, while single underscores inside the tool's own name stay as they are. The `<category>` part is the dict key used in `TOOL_CATALOG`:

```python
"notifications": (
    notifications_server,
    ["mcp__notifications__send_slack_message"],
),
```

The full name therefore depends on where the tool is filed. Under the `"notifications"` key, Sasha writes `mcp__notifications__send_slack_message`. If he had placed the same function under the `"knowledge"` key instead, the correct string would be `mcp__knowledge__send_slack_message`.